Each time the actuals are updated, a finance business partner emails the CFO another copy of the variance report, and older copies keep circulating. A document is a snapshot. Claude Cowork can instead publish the same view as an artifact that reads the actuals through a connector, Cowork's direct link to a system. The result is a link the CFO can open any time to see the latest numbers. He asks for it like this:

```
Publish that variance analysis as an artifact for leadership. Have it read the actuals through a connector so it shows the latest numbers each time it opens.
```

There is one condition to tell leadership about: everyone who opens the artifact connects their own account.